The ad-manager skill belongs to Small Business, Anthropic's plugin in the GitHub repository anthropics/knowledge-work-plugins. Among the skill's reference material is `small-business/skills/ad-manager/reference/gotchas.md`, a list of failure modes that waste a business owner's ad budget. The file says of them, "Every one of these has a dollar figure attached in the real world," and gives that as the reason the skill gates execution so tightly.